**Q: Writing a shared helper that sets Claude beta names as a request header. One service calls Amazon Bedrock's InvokeModel API. Can it use the helper?**

That service needs its own path. Amazon Bedrock's InvokeModel API looks for Claude beta names in the request body and not in a header. Add a field named `anthropic_beta`, with an underscore, whose value is an array:

```json
"anthropic_beta": ["feature1", "feature2"]
```

Give each beta its own element instead of reusing the comma-joined string that your helper builds for the header. The names themselves stay the same as on other platforms, although not every platform accepts every beta.

Your helper still fits the other Bedrock route: Claude in Amazon Bedrock on `bedrock-mantle` endpoints takes beta names in the `anthropic-beta` header.